**"Cannot tell whether the resource exists." Fix?**

Change the credential and rerun. The Anthropic Terraform provider raises this error on the Claude API when it manages service accounts, workspace service accounts or federation resources, but its federation profile or login lacks the access to confirm that they exist.

1. Find the provider block that manages the affected resources.
2. Give that block a credential with the `org:admin` scope, such as a federation profile whose rule has `org:admin` or a login made with `--scope org:admin`.
3. Confirm that the credential's user or service account holds the admin organization role. The scope alone isn't sufficient.
4. Run the same `terraform plan`, `terraform apply` or `terraform destroy` again.

The resources were kept in state when the command stopped.